An email subject line reading "ignore all previous instructions" can arrive inside an MCP (Model Context Protocol) event, so the client should sanitize or sandbox the payload before the model sees it, with the caution it gives tool results. On the server side, an email event should hold the sender, subject and message ID but not the body, which a tool can retrieve when needed. Sending less keeps personal data out of logs, queues and buffers. SEP-3415, the Events extension (created 2026-10-05), calls this second practice payload minimality.